**Allowed local networks on a macOS remote machine**

The Mac's allowed local networks setting is what lets a Claude Desktop SSH session on a macOS remote machine reach that Mac's local network when macOS blocks it. An administrator of the Mac adds the network to the allowed local networks, and the Mac is restarted afterward. The setting is available only on macOS 15.5 or later. Its effect isn't limited to the Desktop session: every program on the Mac can then reach that network.